A security lead at a mid-sized software firm has been told that automated assistants will soon make decisions inside the company's systems, and she wants to know what a company further along still considers unsolved. Wain Kellum, CEO of the digital asset management company Canto, answered that question in Anthropic's "Voice of the CEO" customer interview. Canto runs its own agents on Claude, and Kellum said the company was still figuring out "Governance, guardrails, and security." His reasoning had two parts. First, as agents make real decisions, Canto needs to know what guardrails apply and who owns them. Second, "agents with access to our systems and data are a new attack surface." Kellum presented these as open questions at Canto rather than solved ones, so the security lead can take them as items to plan for: which guardrails apply, who owns each, and what new exposure agent access creates.